**Which subscription illustrated Anthropic's May 2024 terms update**

To show what it meant by a subscription to its consumer services, Anthropic named a single example in its summary of the Consumer Terms of Service changes that took effect on May 1, 2024. The changes concerned payment and management of subscriptions bought through an app, and the example Anthropic picked was Claude Pro.